**Q: `low` vs `medium` vs `high` effort for knowledge work on the Claude API. Numbers?**

From Anthropic's published runs on research and knowledge tasks:

- `high` bought nothing measurable over `medium`.
- `medium` matched the accuracy of `high` for noticeably less money.
- `low` gave up a few points of accuracy and took a third to a half off cost per task.

Lower effort is faster too. The level goes in `output_config.effort`, on models that expose an effort parameter, and you should use only levels the model accepts with your `thinking` setting. These findings give direction and rough size, not a guarantee. Per-model curves change with each release, so test the levels on your own requests and include a hard case. Long-horizon coding showed a steeper tradeoff, so don't carry these figures over to it.